A complete and functional environment, in an eval harness for a Claude application, is one that actually contains what the task requires: its dependencies, its fixtures and services that can be reached. The requirement matters because a case that every variant fails on account of a missing package measures the environment and not the model. An audit should tell accidental gaps of this kind apart from deliberate obstacles, which the eval's author placed there on purpose.